**Keeping approval prompts in a cloud session (TypeScript Agent SDK)**

For an `always_ask` tool's calls to reach `canUseTool` in a cloud session, choose `default` or `acceptEdits` mode rather than `bypassPermissions`. Cloud sessions have `CLAUDE_CODE_REMOTE` set to `true`, and under that value `bypassPermissions` approves the call with no callback. Annotations such as `destructiveHint: true` do not change this. Where the variable is not `true`, `bypassPermissions` still passes the call to the callback. The `always_ask` value belongs to an in-process MCP server's `McpServerToolPolicy` list, supported from Agent SDK v0.3.301 and Claude Code v2.1.301.